**Validating input before I send a `bearer` credential to Claude Tag. What bounds should I enforce on `headers`?**

Enforce three checks. For a `bearer` credential on a Bundle in the Claude Tag API (beta, Claude Enterprise organizations only):

- `headers` must have 1–16 entries, so an empty set is refused.
- Each header's `name` can be up to 128 bytes.
- Each header's `value` can be up to 8,192 bytes.

Measure names and values in bytes, not characters. A request outside these bounds returns `400` with no error code, so checking on your side gives clearer messages. Run the same checks on updates, because sending `auth` for a `bearer` credential replaces the whole object and must include every header with its value.